Kenji maintains an internal admin tool for a game studio. After his script changes the activity recording setting of the studio's Claude organization, he wants to print a plain on-or-off line in the log, and he is unsure which value to trust.

The value to read is `state` in the organization's Compliance Settings. That field reflects whether the Compliance API is enabled. The Claude API's `POST /v1/organizations/compliance_settings` endpoint returns the settings in its response, with `state` in object form:

```json
{
  "state": {
    "type": "enabled"
  },
  "type": "compliance_settings"
}
```

Here `state.type` is `"enabled"`, so the Compliance API is on, and `"disabled"` would mean it is off. Kenji should word his log line around the Compliance API specifically, because Access Transparency events are still captured even when `state` is disabled.